Halfway through typing a request in the Claude Code CLI, Nadia would rather say the rest. With voice dictation in hold mode, enabled by `/voice hold`, she holds `Space` and speaks:

```
> refactor the auth middleware to ▮
  # hold space, speak "use the new token validation helper"
> refactor the auth middleware to use the new token validation helper▮
```

Her words appear as she talks, dimmed until the transcript is finalized. The text is inserted at the cursor position, and the cursor stays at the end of the inserted text. Holding `Space` again appends another recording, while moving the cursor first inserts speech elsewhere in the prompt.

During recording, the prompt cursor becomes a bar that rises and falls with her microphone level, unless `prefersReducedMotion` is turned on. Dictation requires a Claude.ai account and a local microphone.